**Why does plugin_id look like a name instead of an ID?**

*I expected `plugin_id` in the usage report to be the ID of our plugin, but it holds a name with an @ sign. Bug?*

That's the intended behavior for now. In the Claude API's beta Get Plugin Usage response (`GET /v1/organizations/analytics/plugins`), `plugin_id` currently repeats `qualified_plugin_name`, the plugin-plus-marketplace name such as `serena@claude-plugins-official`, and it can be null. The ID of your organization's own matching plugin is in `organization_plugin_id`.

A future API version will change this: `plugin_id` will return the plugin's ID, with the value now found in `organization_plugin_id` moving there. If your code wants the marketplace-qualified name, read `qualified_plugin_name` rather than relying on `plugin_id`.